**`pip install --upgrade anthropic` and OpenTelemetry**

`pip install --upgrade anthropic` installs the Anthropic Python SDK or moves an existing copy to the latest version, which is where OpenTelemetry tracing setup starts in Python.

```bash
pip install --upgrade anthropic
```

A second package is needed only by applications that don't use the OpenTelemetry SDK yet. It supplies that SDK with a console exporter, used afterward to print spans:

```bash
pip install opentelemetry-sdk
```